**Enabling Claude Tag in one approved Slack channel: will it wipe existing settings?**

*Our support channel is already configured for Claude. If I run the setup again just to switch Claude on, do I lose its instructions and the rest?*

No. To turn Claude on in an approved Slack channel with the Claude Tag API, set up the channel with `enabled` set to `true`. A channel that's already set up keeps its other settings, so its existing instructions stay in place.

Watch the spelling by SDK language: in C# and Go the field is `Enabled`, with a capital letter. The Claude Tag API, which manages whether Claude is on in Slack and how it behaves, is in beta and available to Claude Enterprise organizations only.